A beekeeping cooperative keeps hive inspections in a database. Lucia, their volunteer developer, has been dumping each record into a temporary file every night, because she assumed an AI client could only ask a server for things with `file:///` addresses.

The nightly export is unnecessary. In the Model Context Protocol (MCP) 2026-07-28 schema, a client reads a resource by sending a `resources/read` request whose parameters include a `uri` string. That URI can use any protocol, and it is up to the server how to interpret it.

Lucia can therefore choose a scheme of her own, such as `hive://north-field/17`, and have her server map it to a database lookup. The meaning of `hive://` comes entirely from her server's code. A client passes the string as the `uri` parameter, alongside the required `_meta` object, and the server decides what it refers to.